**Finished filling in the workflow improvement template Claude made for me. Now what do I ask?**

Bring the completed template back to Claude in Claude.ai and ask for solution recommendations. A prompt with four requests works well:

```
I've completed the workflow improvement template. Please review my responses and help me understand: (1) How Claude can specifically address the challenges I've outlined, (2) Which Claude features would be most valuable (Extended Thinking, file creation, MCP connections), (3) A practical step-by-step workflow I can implement, (4) Any templates or examples I'll need.
```

MCP connections link Claude to tools such as Google Drive or Gmail. The reply shows which parts of your process Claude can improve, which features make sense for your situation, and what the workflow would look like in practice.